**Reading and managing stored sessions from Python**

Sessions kept in external storage are not what `list_sessions()` and the other standalone functions of the Python Claude Agent SDK look at, because those read session files on the local disk. Store access has its own functions, each given the `SessionStore` adapter as an argument. For reading, use `list_sessions_from_store()`, `get_session_info_from_store()`, `get_session_messages_from_store()`, `list_subagents_from_store()`, and `get_subagent_messages_from_store()`. For renaming, tagging, deleting, and forking, use `rename_session_via_store()`, `tag_session_via_store()`, `delete_session_via_store()`, and `fork_session_via_store()`.